**`Credit balance is too low` on a subscription plan**

`Credit balance is too low` can appear in Claude Code even on a Pro, Max, Ultra, Team, or Enterprise plan, because an approved `ANTHROPIC_API_KEY` in your environment routes requests through that key instead of your subscription. To check and fix it:

1. Run `/status` and look at the `API key` row.
2. Unset `ANTHROPIC_API_KEY` in the current shell and remove it from your shell profile.
3. Relaunch `claude`.
4. Run `/login` if you haven't signed in with your subscription yet.